The /signature-request skill in Anthropic's Legal Productivity Plugin accepts the document to be signed in three ways. A user can upload a file in PDF or DOCX format. A user can give a URL to a document in cloud storage or a CLM (contract lifecycle management system), which the skill writes as the placeholders `~~cloud storage` and `~~CLM`. Finally, a user can refer to it in plain language, as in "The Acme Corp MSA we finalized yesterday".